To have Claude receive a comment you write on a spreadsheet cell, confirm that "Send to Claude" is checked; to ask about a range, such as "Why is this total higher than last month?", select the cells, right-click, and pick "Ask Claude." Both belong to Claude Sheets, in beta on Pro, Max, Ultra, Team, and Enterprise plans. There you can also request changes from Claude or type values and formulas yourself, with more than 250 functions included. Commenting isn't open to people outside your organization.